Checkout hand-off is where the work of the Claude for commerce shopping agent ends for a purchase. After filling the cart, this agent from the open-source blueprint stages a summary that the customer confirms in the developer's app, and the developer's own checkout takes over. For businesses that use a hosted checkout, the back end returns the URL and the host renders it without passing it through the model.